How current is each input behind a client prep document, and what were its figures calculated on? In the fictional Miller example, CRM and portfolio platform data are as of 2026-09-25, meeting notes run through 8/02, email through 9/25, the plan was last updated 2026-05-14, and analytics were run 2026-09-25. The same block records an analytics subject built from current holdings, the amount used along with any exclusions, and the dated reference model. It is the Data Note of the sample `/pre-meeting` document in Anthropic's Claude for Financial Advisors plugin.